**We've run a pub/sub layer between our agents for a while. How would we know we've outgrown it and should move to a common store?**

Look at why your agents publish. Anthropic's post on multi-agent coordination patterns, dated April 10, 2026, gives a specific sign: "If agents in a message bus system are publishing events to share findings rather than trigger actions, shared state is a better fit." A message bus, where agents publish and subscribe to events, suits pipelines in which one event triggers the next step. Once the events mainly carry discoveries for other agents to learn from, shared state, a persistent store that every agent reads and writes directly, matches that use better.